**Q: I was browsing the Claude marketplace and came across something called Within. What is it supposed to be for?**

Within is a plugin listed in the Claude marketplace under the tagline "Explore your org's processes." Its purpose is to bring an organization's processes and operational knowledge into an AI assistant such as Claude. In practice, that means the assistant gains access to information about how a particular company does its work. The listing's own opening line puts it this way: "Bring your organization's processes and operational knowledge into your AI assistant." The marketplace page carries an "Add to Claude" link and a list of the tools that the plugin provides.